**What happens when an agent's model can't take a mid-session system message**

Adding system context in the middle of a Claude Managed Agents session depends on the agent's primary model. If that model lacks support for mid-conversation system injection, a `system.message` event sent to the session is not accepted. The beta API rejects it at validation, and the error is named `model_does_not_support_mid_conversation_system`. Seeing that name points to the primary model as the cause.